What does the company sell most of, and where? A salesperson on an equity desk hears that question from clients and needs both a picture and the figures behind it.

In Anthropic's financial-services repository, the equity-research plugin's initiating-coverage skill marks two charts mandatory in Phase C of Task 5 (Report Assembly). Each is inserted 6.5 inches wide and paired with a Word table extracted from the financial model's Revenue Model tab.

The first, `task4_charts/chart_03_revenue_by_product.png`, goes with a Revenue by Product table of 20-30 rows, typically drawn from rows 5-35. Its columns are product name, historical years, projected years, % of Total and YoY (year-over-year) Growth.

The second, `task4_charts/chart_04_revenue_by_geography.png`, goes with a Revenue by Geography table of 15-20 rows, typically drawn from rows 40-60, showing each region with historical and projected years.